Attaching external storage to a workspace with the Anthropic Terraform provider depends on which credential is in use. An OAuth token works, and so does an API key owned by a user or by a service account. The one credential ruled out for writing `inference_data_privacy` on `anthropic_beta_workspace` is an Admin API key, which can't set it.